**"Geographic and regulatory footprint"**

"Geographic and regulatory footprint" is a heading in the Company Profile template shared by Anthropic's Claude for Legal plugins. Four fields sit under it. The first lists the jurisdictions the organization operates in, with the sample entry "US (CA, NY, TX), UK, EU (DE, FR), AU, SG". The second names the primary jurisdiction, where the bulk of work happens. The third lists the regulators the organization is subject to, limited to those that apply; SEC, FTC, ICO, EDPB, ASIC and OAIC are the examples given. The last records open regulatory matters, or none.